A `callout`, in Anthropic's `k12-lesson-plan-creation` skill, is something the teacher has to find at a glance in the middle of a lesson. In a Claude Doc it therefore stands apart from the script around it. Claude renders it as a block of its own, either a quote block or a one-cell table, with its label in bold on the first line.